**Q: URL and headers for creating a Managed Agents session with curl?**

For the Claude API, send a POST to `https://api.anthropic.com/v1/sessions` with four headers: the JSON content type, the API version, the Managed Agents beta flag and your API key as a bearer token.

```bash
curl https://api.anthropic.com/v1/sessions \
    -H 'Content-Type: application/json' \
    -H 'anthropic-version: 2026-10-21' \
    -H 'anthropic-beta: managed-agents-2026-04-01' \
    -H "Authorization: Bearer $ANTHROPIC_API_KEY" \
    -d '{
          "agent": "agent_011CZkYpogX7uDKUyvBTophP",
          "environment_id": "env_011CZkZ9X2dpNyB7HsEFoRfW"
        }'
```

Replace the agent and environment IDs with your own. This host and this authentication are for `api.anthropic.com`. Claude Platform on AWS uses a different URL with AWS SigV4 signing, and the Anthropic-managed Google Cloud option uses its own URL with a `gcloud` access token.